**Q: My nf-core/atacseq run finished and the results directory has a lot in it. Which files do I actually need, and where are they?**

The bio-research plugin's reference for nf-core/atacseq 2.1.2 picks out four key outputs:

- `*.mLb.mkD.sorted.bam`, in `bwa/mergedLibrary/`, are the filtered, deduplicated alignments, ready for analysis.
- `*.bigWig`, in `bwa/mergedLibrary/bigwig/`, are coverage tracks for viewing in a genome browser.
- `*.narrowPeak`, in `macs2/narrowPeak/`, are the MACS2 peak calls, in BED format.
- `consensus_peaks.bed`, in `macs2/narrowPeak/consensus/`, holds the peaks merged across replicates.

All of these paths are relative to the results folder. The reference's own downstream examples, for peak annotation and motif analysis, start from `consensus_peaks.bed`.